**Premortem: three ways a homegrown checkpoint verifier could break in February 2027**

A premortem imagines that a failure has happened and asks what caused it. The subject is a verifier you wrote for the Access Transparency transparency log (beta), which is read through the Compliance API. From February 5, 2027, the log's checkpoints (signed statements of its size and root hash) are served with two signatures, ECDSA and ML-DSA-65. Before then they have only ECDSA. The added key has algorithm `ml_dsa_65`, key hash `acf4766b` and SHA-256 fingerprint `acf4766bb0f726acbfadbd97c1234eaafdc2ff8442dbc7e56f4b8ac8528d336a`. It signs next to the ECDSA key `1dff5fe4`.

**Failure one: the parser expects a single signature line.** Valid checkpoints are rejected as malformed. The fix, due before February 5, 2027, is to accept more than one line.

**Failure two: the key loader crashes.** `GET /v1/compliance/transparency_log/keys` adds the ML-DSA-65 key to `log_keys` once that key begins signing, so earlier live runs do not meet it. An ECDSA-only loader that parses every `verifier_key` then hits a type it cannot read. The fix has the same deadline: test `algorithm` first and skip unsupported keys before any parsing.

**Failure three: ML-DSA-65 is enforced too soon.** A verifier that supports the algorithm should demand that signature in addition to the ECDSA one. Making it mandatory on February 5 is premature, though. Before February 12, 2027, one week after the key starts signing, a checkpoint that lacks it is to be accepted.

Teams that run Anthropic's `axt-verify` tool can close this premortem without tasks. The tool checks signatures from the keys built into its release and needs no change for the second signature.